**Q: Domain lists feel too blunt for us. Is there a way for an agent to stop and get an OK before it searches or opens a page in Claude Managed Agents?**

Use permission policies. They are the Claude Managed Agents feature for requiring approval before an agent searches or fetches, which covers the `web_search` and `web_fetch` tools.

They address a different need from domain lists. On a self-hosted server, `web_tools.allowed_domains` and `web_tools.blocked_domains` limit which domains agents read, but they don't limit search queries, and each query still goes to the search service. A permission policy lets you require approval before the search or fetch happens. Remember that a self-hosted server has both tools off until the operator enables them.